**Q: CodeCommit + SSH remotes + Claude Desktop. Can I leave it as is?**

No. On Claude for Government and Claude Desktop on third-party (3P), Git over SSH to AWS CodeCommit will stop working when Claude runs it in chats and tasks. The date to be ready by is January 4, 2027.

Each user who works with CodeCommit should set up HTTPS credentials for the service, then switch the remote of every clone to the repository's `https://` URL. One more check applies on 3P only: if an entry for CodeCommit in your list of allowed hosts (`allowedEgressHosts`) ends in `:22`, an administrator should allow the HTTPS host on port 443.